Suppose a team has its own procedure for preparing a weekly report and wants Claude to load it when that task comes up. From October 16, 2025, the Agent Skills beta let developers package such organizational workflows, as well as domain expertise, into folders of instructions, scripts, and resources, provided the code execution tool was enabled. These were custom Skills, uploaded through the `/v1/skills` endpoints of the Skills API.